**Giving a slow AWS sign-in more time in Claude Code**

Some AWS credential chains include an interactive sign-in that can't finish in a minute; SSO with MFA through a wrapper like `aws-vault` is one example. Claude Code stops resolving the chain after 60 seconds by default and fails with `AWS default-chain credential resolve timed out`. Where the extra time is legitimately needed, you can extend the limit by giving a larger number of milliseconds, for instance `180000` for three minutes, in `CLAUDE_CODE_AWS_CHAIN_RESOLVE_TIMEOUT_MS`.